Rust is the exception among the Claude API SDKs where the tool runner is concerned, because its SDK does not provide one. The tool runner is a beta helper that executes tools when Claude calls them, handles the request/response cycle and manages conversation state. Python, TypeScript, C#, Go, Java, PHP and Ruby each have it. A Rust program uses the manual loop instead, meaning that its own code deals with tool calls, tool results and conversation management.